**Q: My friend has Opus in her Claude menu and I don't. Is my account broken?**

Probably not. Your Claude plan determines both which models you get and how high your usage limit is. The Free plan includes Haiku and Sonnet. Paid plans add Opus, along with more headroom on usage. Fable is handled differently: how you get it depends on the plan, and on some plans it runs on usage credits. If you use Claude through your job, there is one more possibility, since an admin can set which models show up in your model menu. So a missing Opus points first to a Free plan or to a workplace setting.